A renovation contractor's estimating tool looks up excerpts from the company's price book. Each client also sends a brief as a document, sometimes with pictures of the room. The developer planned two calls to Claude, one for the excerpts and one for the attachments.

One Messages API call is enough. A `search_result` block holds retrieved text with a source and a title, so Claude can cite it. In a user message, it can sit beside any other content block:

```json
{
  "role": "user",
  "content": [
    {
      "type": "search_result",
      "source": "https://pricebook.example.com/tiling",
      "title": "Tiling Labor Rates",
      "content": [{ "type": "text", "text": "Wall tiling is billed per square meter." }],
      "citations": { "enabled": true }
    },
    { "type": "text", "text": "How should I price the kitchen in this brief?" }
  ]
}
```

The brief joins that array as a document block, and the pictures join as image blocks. This freedom doesn't extend to a `tool_result`, where search results can't be mixed with other block types. Managed Agents accepts `search_result` blocks only in tool results.